Up to three copies of a plugin upload can leave a Claude SDK client during a single call, because failed requests are resent by default. A developer who wants one request per Claude Plugins API call configures zero retries on the uploading client. The option is `option.WithMaxRetries()` in Go, `MaxRetries` in C#, `.maxRetries()` in Java, and `maxRetries` in PHP and TypeScript, all spellings of `max_retries`, which takes the value `0` for this purpose.